Claude Code users can buy additional usage beyond their rate limits with the `/usage-credits` command. To keep that command out of sight, give the value `1` to an environment variable whose name differs from the command's: `DISABLE_EXTRA_USAGE_COMMAND`. If `/upgrade` should be hidden as well, the matching variable is `DISABLE_UPGRADE_COMMAND`, again with `1`. Both can be stored in a `settings.json` file:

```json
{
  "env": {
    "DISABLE_EXTRA_USAGE_COMMAND": "1",
    "DISABLE_UPGRADE_COMMAND": "1"
  }
}
```